**How to roll out Cowork in a large enterprise, according to Thomson Reuters' CTO**

Cowork is Anthropic's product that lets Claude work with local files and complete tasks autonomously. In a Q&A with Anthropic, given while Thomson Reuters was still piloting it, CTO Joel Hron offered four lessons for other large enterprises.

1. **Start with a focused group of capable early adopters.** Let them pressure-test real workflows. Thomson Reuters did this when Cowork reached early access: it held back from an immediate enterprise-wide push and began with a few employees who were already sophisticated users of Claude, which Hron called a controlled way to evaluate agentic workflows against real enterprise tasks.

2. **Pick meaningful use cases.** In Hron's words, "Trust builds when the system proves itself on consequential tasks."

3. **Treat governance as an enabler.** Hron argued that clear guardrails, approved connectors and explicit expectations around human validation "allow you to move faster, not slower." His company handled Cowork as it handles any significant capability, through structured evaluation, limited rollout and clear governance expectations. Its own guardrails are least-privilege access through approved connectors, strong data handling standards, and human validation for consequential outputs.

4. **Measure value beyond time savings.** Some of the most important gains, Hron said, come from higher-quality work and from new workflows that had previously been impractical.

Thomson Reuters also keeps an active partnership with Anthropic, supplying enterprise feedback and collaborating on readiness for environments like its own.